**Once Idiolect has my voice, does the effect cover edits to existing text as well as new drafts?**

Yes, by Idiolect's own description. The Claude marketplace listing for the plugin says that after you capture your voice, "every draft or rewrite the connector returns comes back sounding like you." The connector here is Idiolect itself, so the claim concerns the text that Idiolect returns. It also carries a condition: the voice has to be captured first, a one-time step in which Idiolect builds a profile from a few things you have written. The plugin's tool list has an entry for each kind of output, `draft_in_voice` and `rewrite_in_voice`.